**Silencing Datadog monitor notifications**

To stop a Datadog monitor from sending notifications, schedule a downtime. This works even when only one monitor needs muting: give the downtime a `monitor_identifier` of `{"monitor_id": <id>}`, which is the documented muting method according to the datadog-api skill in Anthropic's claude-tag-plugins repository. Version choice matters, because the skill's endpoint reference lists the v1 path `/api/v1/downtime` as deprecated. New calls should therefore go to the v2 path, `/api/v2/downtime`.